**I'm building a review bot on Claude Managed Agents and want it to be able to call my own test runner. Do I have to give up the built-in tools to add one of mine? I'm using TypeScript.**

You can have both. The agent's `tools` array holds the built-in `agent_toolset_20260401` entry and your own entries side by side. Declare yours with `type: "custom"`, a `name`, a `description`, an `input_schema` describing the arguments, and a `permission_policy`:

```typescript
const agent = await client.beta.agents.create({
  name: "Code Reviewer",
  model: "claude-opus-5-6",
  tools: [
    {
      type: "agent_toolset_20260401",
      default_config: { enabled: true, permission_policy: { type: "auto" } },
      configs: [
        { name: "web_fetch", enabled: false },
        { name: "web_search", enabled: false },
      ],
    },
    {
      type: "custom",
      name: "run_tests",
      description: "Run the test suite",
      input_schema: {
        type: "object",
        properties: {
          test_path: { type: "string", description: "Path to test file" },
        },
        required: ["test_path"],
      },
      permission_policy: { type: "auto" },
    },
  ],
});
```

When the agent invokes `run_tests`, the session's event stream delivers an `agent.custom_tool_use` event carrying the tool's `name` and `input`.